Setting `CA:TRUE` without marking the extension critical leaves a root short of what an MCP tunnel in Claude Enterprise requires. So does a list of key usages that omits `keyCertSign`, or a certificate that lacks a subject key identifier. A successful upload doesn't prove that every requirement is met, so review three extensions on your certificate authority (CA) certificate: `BasicConstraints`, `KeyUsage`, and `SubjectKeyIdentifier`.